**Q: I'm migrating error handling from `is_error` to the `status` field. What does a valid failure block look like on the Claude Messages API?**

**A:** It has `status: "failed"`, text `content` that isn't empty, and no `is_error` field:

```json
{ "type": "tool_result", "tool_use_id": "toolu_01", "status": "failed", "content": "job-31: the upload ran out of disk space." }
```

`failed` means the same as `is_error: true` and has the same content rule. During the migration, check for serializers that write a default `is_error: false`. A `tool_result` block can't have both `status` and `is_error`, whatever their values, and `false` counts. Batch processing is an exception to the whole migration, because a `tool_result` block there can't have a `status` field at all.